**I'm brand new to the Model Context Protocol and keep seeing people mention "the registry." What does it actually do for anybody?**

The MCP Registry is the official metadata repository for publicly accessible MCP servers, currently in preview. It offers four things:

- Server creators get a single place to publish metadata about their servers.
- Namespaces, the prefixes of server names, are managed through DNS verification.
- MCP clients and aggregators get a REST API for discovering which servers are available.
- Installation and configuration information comes in a standardized form.

If you build servers, the publishing side is the part you will use. If you build a tool that lists or finds servers, the REST API is the relevant piece.